`clear_tool_uses_20250919` and `clear_thinking_20251015` are the two strategy names that server-side context editing accepts on the Claude API. The first performs tool result clearing; the second performs thinking block clearing. Configuration is per strategy, so the settings for one are chosen independently of the other. Both belong to a beta feature enabled by the `context-management-2025-06-27` header. In Python, a strategy is named by its `type` in the `edits` list:

```python
context_management={"edits": [{"type": "clear_tool_uses_20250919"}]}
```